Neither the platform's bucket nor the customer's bucket holds the data for some end customers of a company that serves Claude through Amazon Bedrock. Their data goes to Amazon's storage instead, and Safety Case review falls to Amazon rather than to the platform or the customer. These are the end customers who are not eligible for Enterprise Frontier Safeguards (EFS), the program that keeps retained prompts and responses in customer-controlled storage.